**The Model Context Protocol: a definition**

The Model Context Protocol, usually shortened to MCP, is an open standard that defines how large language models (LLMs) communicate with external systems. It gives an LLM a foundation for connecting to outside systems, tools and applications, both to access data and to take actions.

Anthropic explains the idea with a hardware analogy, calling MCP "USB-C for LLMs." Electronic devices once came with their own cables: Lightning for the iPhone, micro-USB for Android phones, and proprietary connectors for cameras. USB-C offered one universal connector for phones, laptops and other devices, and connectivity became seamless as more devices adopted it. MCP plays the same part in software by supplying a universal format through which LLMs connect with external systems.

The software equivalent of the many cables was custom integration code. Before MCP, each application and database needed its own code to connect with an LLM. Google Drive required one integration, Slack required another, and Figma required a third. MCP replaces these with a single, standardized format for connecting such tools to Claude, Anthropic's AI assistant, and to other AI applications.

Every MCP connection has two sides. AI agents and chatbots such as Claude create MCP Clients, which let them connect outward. Applications such as Notion, Canva or Figma make their tools and data available through MCP Servers. The protocol is open-source, so building either side is open to anyone.